# Matching Finance Roles to S&P Global Plugin Skills

The S&P Global Plugin's skills produce research and documents from S&P Capital IQ data, and each skill mentioned here requires an S&P Global LLM-ready API subscription. These pairings of roles and skills illustrate possible uses.

**Buy-side or sell-side analyst.** The Equity Research type of the Tearsheets skill delivers an investment thesis snapshot in a short company document called a tearsheet. Ahead of an upcoming report, the Earnings Previews skill assembles consensus estimates, recent guidance, analyst sentiment and key things to watch into a structured preview, all sourced from S&P Capital IQ. The plugin's README illustrates it with "Give me an earnings preview for Salesforce."

**Banker.** The Investment Banking / M&A tearsheet presents a company profile in transaction context. For pitch preparation, the Industry Transaction Summaries skill uses S&P Capital IQ transaction data to summarize recent M&A and deal activity within a sector or for a specific company. Its example prompt is "Summarize recent transactions in the data infrastructure space".

**Internal strategic team.** The Corporate Development tearsheet is an acquisition target profile. Transaction summaries also serve market mapping and competitive intelligence, according to the README.

**Commercial team.** The Sales / Business Development tearsheet, the fourth audience type, is built for client meeting prep.

One condition applies to every role. The skills are provided as-is, as starting points that firms are encouraged to adapt to their own processes, templates and data needs. Generated outputs and data are not guaranteed to be correct, and the README says always to verify LLM-generated outputs for correctness.